Nadia already lifted the meeting window above the rest of her coaching site, yet clients still report a dark, empty area after joining. She had given `#zmmtg-root`, the root container of Zoom's interface, fixed full-viewport positioning and `z-index: 9999 !important`.

A hidden interface is only one explanation. The Zoom Meeting SDK troubleshooting guide, from the partner-built Zoom plugin in Anthropic's `knowledge-work-plugins` repository, says to be critical when a "black screen" persists on the web and names three other possibilities. Camera permission may have been denied, or no video was started. In Component View, one of the SDK's two web views, the container may be `display:none` or have `height: 0`. Global CSS resets, rules that apply across the whole page, may be breaking Zoom's layout.

Nadia checks each in turn: the camera permission and video state, the container's styles, and her stylesheet's resets.